**Q: There are so many ways to customize Claude Cowork that I'm a bit stuck. Should I be writing skills on day one? What order do people actually follow?**

Skills usually come later. Most people start with connectors, which link Claude to tools like Slack or Microsoft 365, and Instructions, the standing rules for tone, formatting and conventions. After running the same task a few times, they write a skill, an instruction file that makes that specific task repeatable. Sharing tends to be the last step, and it happens once a teammate asks how to set theirs up the same way. For a first day, connect your tools and write your Instructions.